**Q: When a user loses a breakout room role, I figure the Zoom Windows SDK calls the removal callback with the old interface pointer so I know which one to drop. Right?**

No, the removal callbacks take no arguments. The callback's name identifies the role. `IMeetingBOControllerEvent` in the Zoom Windows Meeting SDK has five of them: `onLostCreatorRightsNotification`, `onLostAdminRightsNotification`, `onLostAttendeeRightsNotification`, `onLostDataHelperRightsNotification` and `onLostAssistantRightsNotification`.

The example listener in the partner-built Zoom plugin, from Anthropic's `knowledge-work-plugins` repository, keeps each role's interface pointer in a member variable, and in each removal callback it sets the matching one to `nullptr`:

```cpp
void onLostAdminRightsNotification() override {
    std::cout << "[BO] Lost ADMIN role" << std::endl;
    m_boAdmin = nullptr;
}
```

The other four overrides follow the same pattern for `m_boCreator`, `m_boAttendee`, `m_boData` and `m_boAssistant`.